The "telephone game" is Anthropic's name for a failure mode of multi-agent systems in which agents are split by problem type. Such agents pass information back and forth, and each handoff degrades its fidelity. Anthropic's article "Building multi-agent systems: When and how to use them" (January 23, 2026) reports one experiment with agents specialized by software development role: planner, implementer, tester and reviewer. In that experiment, the subagents spent more tokens on coordination than on actual work.